**Giving Claude Desktop the organization ID for a migration**

Both ways of migrating Claude Desktop to Claude Enterprise need the organization's ID deployed to each computer. An administrator copies **Organization ID** from **Organization settings > Organization and access** and stores it with no braces, and in the registry or a profile with no quotation marks. The key that holds it is `importThirdPartyHistoryIntoOrgUUID`. Macs receive it in a custom settings payload for `com.anthropic.claudefordesktop`:

```xml
<key>importThirdPartyHistoryIntoOrgUUID</key>
<string>YOUR-ORGANIZATION-UUID</string>
```

Windows computers get it from an elevated PowerShell window:

```powershell
reg add "HKLM\SOFTWARE\Policies\Claude" /v importThirdPartyHistoryIntoOrgUUID /t REG_SZ /d "YOUR-ORGANIZATION-UUID" /f
```